**"Give it the artifact" and `@` file references in Claude Code**

"Give it the artifact" is a Claude Code prompting pattern with two forms. You can paste errors, logs, screenshots, and plan output straight into the prompt, or you can type `@` to reference a file. Either way, Claude Code reads the original material instead of your description of it. A file reference looks like this:

```text
why is the build failing? @build.log
```

The `@build.log` part points Claude Code at the log file itself.